A software lead at a contract research group is cataloging the tools his analysts use and has an empty column for license terms. One entry is a workflow that estimates the probability that a registered clinical trial meets its goal, and he needs the license name and the place where its text lives.

The tool is the clinical-trial-forecast skill, which Anthropic publishes in the anthropics/life-sciences GitHub repository and which runs in Claude Science. Its README states the license as Apache 2.0 and points to `LICENSE.txt` for the terms. That link appears in `clinical-trial-forecast/README.md`, under the License heading. The software lead records "Apache 2.0" in his catalog for this skill and opens `LICENSE.txt` to read the full terms.